**Why an MCP tunnel rollout needs spare capacity**

During a rollout, one extra pod joins the two that are already running, so capacity planned around steady state comes up short. Each pod asks for 1 CPU and 1 GiB of memory, and the cluster must be able to hold three of them. This is the Kubernetes sizing requirement for the Claude Enterprise MCP tunnel stack. Alongside that capacity, the deployment calls for OpenSSL 3, cosign 3 or later, Helm 3.19 or later, and `kubectl`.